**I'm new to Zoom development and just want a meeting inside my web app that looks like normal Zoom. I don't care much about custom styling. Is there a ready-made option?**

Client View in the Zoom Meeting SDK for Web fits that description. It embeds a Zoom meeting in your web application as a full-page takeover, and the interface your users see is identical to the Zoom Web Client. The Client View skill in the partner-built Zoom plugin (GitHub repository anthropics/knowledge-work-plugins) describes it as best for quick integration with the standard Zoom UI, where minimal customization is needed. Keep the full-page behavior in mind when you plan your layout, because the meeting occupies the page.